A software developer likes to know exactly which actions an add-on gives Claude before she installs it. She is considering a memory that follows her across AI assistants and wants the full list of what Claude would be able to call.

The Configure Memory plugin's listing in the Claude marketplace names five tools:

```
configure_profile_read
configure_profile_search
configure_profile_remember
configure_profile_remember_many
configure_profile_forget
```

All five names refer to the Configure profile, where a user's saved memories are kept. The listing also describes what Claude does with the plugin: it shows the profile when asked, searches it when help depends on something saved, saves one fact or a few at once, and deletes a memory it saved. Bringing in memories from other assistants happens during account setup on configure.dev, not through Claude.